Upload Wallets is step 1 of the tres-onboarding skill in the TRES Finance plugin for Claude Code. It invokes the tres-wallets-upload skill, which guides the user through adding on-chain wallets, exchange accounts or both into TRES. Once the wallets are created, Claude confirms the count and proceeds, using the transition "Wallets are uploaded. Next, we'll collect on-chain data for them."